**Q: Reviewing the schema of the email-agent demo in claude-agent-sdk-demos. What's the index on `imap_uid` doing there?**

It's there for speed: the index on `imap_uid` improves lookup performance for IMAP operations. In the email-agent demo of anthropics/claude-agent-sdk-demos, `imap_uid` is a column of the `emails` table that stores IMAP server UIDs. The `add-imap-uid.sql` migration, dated 2025-10-28, added that column to enable direct IMAP operations (star, archive, mark as read) without searching, and the index makes the lookups for such operations faster.

Keep in mind which rows have a value in the indexed column. Emails that existed before the migration have `NULL` for `imap_uid`, whereas emails synced after it have their UIDs populated.